An associate general counsel at a logistics company has to send a preservation notice for a new lawsuit. He also cannot remember which older notices are still in force and which can be lifted.

These notices are legal holds, and the `legal-hold` skill in Anthropic's `litigation-legal` plugin (claude-for-legal repository) manages them. It can issue a hold, refresh one, release one, or report on status. The command takes the matter's slug, its short folder name, and a flag for the action:

```
/litigation-legal:legal-hold [slug] [--issue/--refresh/--release/--status]
```

The skill writes the notice as a `.docx` and updates the `legal_hold` fields in the portfolio log, `_log.yaml`, so the ledger reflects the hold. Notices for issue, refresh and release sit in the matter's folder as `legal-hold-v[N].docx`. Like every output of the plugin, a notice is a draft for attorney review.